**Is there an approve/deny flow over HTTP for when a Claude Enterprise member asks for a bigger spend limit? Paths, please.**

Yes, through the spend limit increase requests resource of the Spend Limits API. It has four endpoints:

```
GET  /v1/organizations/spend_limit_increase_requests
GET  /v1/organizations/spend_limit_increase_requests/{id}
POST /v1/organizations/spend_limit_increase_requests/{id}/approve
POST /v1/organizations/spend_limit_increase_requests/{id}/deny
```

The `GET` routes return members' requests for a higher limit along with the context needed to decide. The two `POST` routes settle a single request, one by approving it and the other by denying it. Authenticate with an Enterprise Admin API key: reading takes the `read:spend_limits` scope, and approving or denying takes `write:spend_limits`. Claude Console organizations don't have these routes, because the API is for Claude Enterprise only.